A paid-media manager has heard that agencies now let software watch campaigns, and he wants to know who actually changes the budgets: the software or a person.

At JAKALA, the Milan-based data and AI company in Anthropic's case study, people do. Each major client account runs a network of specialized Claude-based Performance Agents covering search and shopping, programmatic, social platforms, creative-asset diagnostics, and incrementality reads. Each agent connects via MCP to the client's ad accounts and to JAKALA's geo-intelligence engine, reasons across the combined data, flags anomalies, and proposes specific actions. A human pod then handles review, approval, and execution. Amedeo Guffanti, Global Managing Director of JAKALA's Activation Business Line, explained: "The agents do not replace planners. They turn every planner into a senior planner."